**Q: My generated summaries keep opening with "Here is the summary" and that text ends up in my search index. How do I stop it?**

Forbid it in the prompt. The Claude Cookbook retrieval augmented generation guide (July 2, 2024) does this when it asks `claude-haiku-5-5` to summarize document chunks for embedding. Its prompt ends with an explicit ban on preamble, meaning introductory words before the real content:

```text
Avoid using any preamble whatsoever in your response. Statements such as 'here is the summary' or 'the summary is as follows' are prohibited. You should get straight into the summary itself and be concise. Every word matters.
```

The instruction names the unwanted phrases and states what to do instead, so that the response starts directly with the concise summary. The guide's code stores the reply after only a `.strip()`, so any preamble would be embedded too.